**My Claude Agent SDK subagent should keep almost all its tools, just not the ones from MCP servers. Do I have to list every MCP tool by hand?**

You don't. The `disallowedTools` field of an `AgentDefinition` takes an array of tool names to remove from the agent's tool set, and it also accepts patterns at the MCP server level. `mcp__server` or `mcp__server__*` removes every tool from that one server, where `server` stands for the server's name. `mcp__*` removes every MCP tool from any server. This TypeScript definition drops Bash and all MCP tools:

```typescript
const agents = {
  "doc-reviewer": {
    description: "Reviews documentation files.",
    prompt: "You review documentation for accuracy.",
    disallowedTools: ["Bash", "mcp__*"]
  }
};
```

The Python SDK spells the field the same way, `disallowedTools`.